**Q: Does everyone on `claude-opus-4-6` have to lower max tokens when upgrading self-hosted Claude Managed Agents from 0.16.0? We call it through a model gateway.**

Not everyone. The change applies when you upgrade from 0.16.0 or earlier, use `claude-opus-4-6` or `claude-opus-4-7` through a model gateway or Amazon Bedrock, and requests for 128,000 output tokens are refused or throttled there.

Find out how your gateway treats requests of that size. If it refuses or throttles them, set this for those models under `models.settings`:

```yaml
max_tokens: 64000
```

If it accepts them without throttling, you don't need the setting.